If a bulk Claude job is created on a Monday morning and takes the full 24 hours allowed, one day of its 29-day result window is already gone when it finishes, because the clock started at creation. Such a long run is the upper bound rather than the norm, since most finish within 1 hour. These figures describe the Message Batches API, which runs Messages API requests asynchronously.